**Retiring a plugin that comes from a repository**

An administrator who wants to remove a plugin that Claude Enterprise pulls from Git has to make the change in the Git repository. A deletion through the Plugins API would last only until the following sync, so the API does not allow it. Uploads are ruled out for the same reason: whatever was uploaded would be undone at the next synchronization. These rules cover every synchronized marketplace, meaning a plugin container whose source is `github`, `gitlab` or `public_git` rather than `manual`.